**Won't Claude lose its place if I drop the partial output?**

*Years of continuing truncated answers taught me to feed the fragment back as assistant text. With Resumable Messages on the Claude API, I'm about to copy each `incomplete_content` item into `messages` so that nothing is forgotten. Any catch?*

Don't copy them. Items of `incomplete_content`, the list that shows the block a paused response didn't finish, must stay out of `messages`. That rule covers every item type, whether it's `incomplete_text`, `incomplete_tool_use` or another.

In the Resumable Messages beta the field exists for information only, and a client that resumes the turn is free to ignore it completely. What shows that you can resume is `stop_details.resumption` with the type `available`, which carries the token.